The Ravio MCP, which connects Claude to Ravio's compensation benchmarks and a user's own pay and salary bands, is described in Ravio's Claude marketplace listing through four example tasks. A user can price a role, find flight risks across a team, model band scenarios, or draft an offer letter for a top candidate. Ravio says all of this can happen in one conversation.